**We build on Google Cloud. Are GitHub-mounted Claude Managed Agents sessions limited to the Claude API, and is there a special header involved?**

They aren't limited to the Claude API. GitHub access in Claude Managed Agents, meaning mounting a repository into the session sandbox and connecting the GitHub MCP server for pull requests, is offered on three platforms: the Claude API, Claude Platform on AWS, and Claude Models on Google Cloud (Anthropic managed). For Google Cloud, that Anthropic-managed offering is the one listed. The feature is in beta on all three platforms, and its beta header is `managed-agents-2026-04-01`. In the Python SDK the related calls sit under the beta namespace, for example `client.beta.agents.create` and `client.beta.sessions.create`.